With prompt caching on the Claude API, prompt tokens fall into three billing groups. Some are stored in the cache during the request and cost roughly 1.25× the normal rate. Some come out of the cache at a lower price, which depends on the model. The rest bypass the cache and cost full price. The response's `usage` object gives the count for each group, in that order, as `cache_creation_input_tokens`, `cache_read_input_tokens` and `input_tokens`.